Under `clear_tool_uses_20250919`, the Claude API starts removing tool results when conversation context passes the configured threshold, taking the oldest first in chronological order. The strategy is part of context editing (beta) and fits agentic workflows with heavy tool use, where file contents or search results lose their value after Claude has processed them. A Python SDK call to `client.beta.messages.create` enables it with default options through two arguments:

```python
betas=["context-management-2025-06-27"],
context_management={"edits": [{"type": "clear_tool_uses_20250919"}]},
```